A mobile build bot sends Claude partial build output as it arrives. The last log line has already gone out in a progress message, so the developer closes the job with a blank result. Claude sometimes goes on waiting for more output.

This involves async tools on the Claude Messages API, where a slow call gets `tool_result` blocks with `status: "running"` and then a final result. The API accepts a `completed` result with no `content`, but Claude might then call `wait`, the tool it uses when it has nothing to do until a result arrives. When a running result already carried the last output, end the call with a final result that has short `content`. A final result needs no `status`:

```json
{
  "type": "tool_result",
  "tool_use_id": "toolu_01",
  "content": "Job 12 has finished."
}
```